**Decision guide: can your organization join the Development Partner Program?**

The Development Partner Program is Anthropic's optional program for organizations that choose to share their Claude Code sessions so that Anthropic can improve its services, including by training models. These questions show which path applies to you.

**Do you want your sessions used for training at all?**
If not, there is nothing to join. By default, Anthropic doesn't train its models on data generated through commercial products such as Claude Enterprise or the Claude API. The program is an opt-in that permits the use of Claude Code sessions.

**Is your account on Anthropic's zero data retention agreement?**
If it is, the account is not eligible for the program.

**Is your organization on invoice billing?**
Contact your Anthropic account executive. That is how an invoiced organization finds out whether it is eligible.

**Is your account on prepaid billing?**
The Claude Console doesn't currently provide an option to join. If your organization joined earlier, it can leave from the Claude Console, but after leaving it can't rejoin there.

| Situation | What applies |
|---|---|
| Zero data retention agreement | Not eligible |
| Invoice billing | Ask the Anthropic account executive about eligibility |
| Prepaid billing, not enrolled | No join option in the Claude Console at present |
| Prepaid billing, already enrolled | Can leave; can't rejoin from the Claude Console |